`text` blocks are the only part of the first model's output that a fallback model continues from after a mid-stream refusal. This applies to server-side fallback, the Claude API beta that retries a refused request on another model. The first model's other blocks stay in `content`, but the fallback model doesn't read them. A request that enables Resumable Messages follows different rules for which blocks stay in `content`.